Amara is a student contributor to an open-source library hosted on GitLab. She wants the pipeline to have Claude look over each proposed change, but a pipeline has nobody at a keyboard, and she can't see where the request would be typed.

Claude Code for GitLab CI/CD, a beta integration maintained by GitLab, runs the Claude Code CLI inside a job, and the CLI's `-p` flag provides instructions inline. The text that follows `-p` is the task for that run. With Claude Code installed in the job and credentials stored as CI/CD variables, her script needs this line, where MR means merge request:

```yaml
script:
  - claude -p "Review this MR"
```

Exact flags may vary by version of `@anthropic-ai/claude-code`, so she can run `claude --help` in the job to see the supported options.